A team running long agent sessions on Claude Mythos 5.2 wants to summarize old history yet retain the most recent turns, or to have the summary written by a parallel request and swapped in afterwards. Done purely on the client, both designs edit the history that preserved thinking compares, so the kept `thinking` blocks stop matching. There is a route that makes keep-tail and background compaction append-only, and it is a Claude API beta feature: on-demand compaction, identified as `compact-2026-09-04`.